**When generated SQL arrives inside triple backticks**

Telling Claude not to use a code block does not guarantee a bare query: `claude-opus-5-5` may still return SQL wrapped in a Markdown code fence, the triple-backtick markers that set off code. Since the string is passed straight to the SQLite cursor, the Claude Cookbook notebook "How to make SQL queries with Claude" cleans it before execution. It uses Python's string methods `removeprefix`, `removesuffix` and `strip` on the response text held in `sql`:

````python
sql.removeprefix("```sql").removeprefix("```").removesuffix("```").strip()
````